**How do I get a targeted lead list from Lusha inside Claude, and will it have phone numbers or just emails?**

Use the `prospect` component of the Lusha plugin, which is listed in the Claude marketplace. It builds a targeted list from Lusha, and that list can be made of contacts or of companies. You get both kinds of contact detail, because `prospect` returns verified phone numbers alongside emails. To start, describe the people you want in plain language: Lusha's listing gives "find me [title] at [company type]" as the sort of request that `prospect` is meant for, with your own job title and company type filled in.